**Is there anything from Anthropic that covers building shopping agents from design through launch?**

Yes. Anthropic published "A guide to the anatomy of effective commerce agents," an article on the Claude Platform written by Ali Shazal and Matthew Koen and dated September 2, 2026. Its intended readers are the engineers and engineering leaders who build commerce agents or other consumer-facing agents.

The article has three parts. Part 1 covers the architecture, which the authors describe as something a team decides once. Part 2 deals with latency and cost. Part 3 is about running the agent in production, and takes up memory, safety, evals, and scaling the work across an organization.